**Why a plugin installed with no prompt, or stopped to ask**

A plugin that lands at user scope in a Claude Code session with nothing to confirm can come from this combination: Claude Code v2.1.339 or later, plus a typed install command whose marketplace source is a git address like `owner/repo`. Change either condition and two steps appear. With an older version, a local path, or a URL to a hosted `marketplace.json`, Claude Code has you approve a not-yet-added marketplace and then pick the install scope (user, project, or local) from the plugin's details. The command in both cases has this shape:

```text
/plugin install deploy-helper --marketplace your-org/plugins
```